A requirement that names an unpublished version can't be installed, so an upgrade of the `anthropic` Python SDK to 1.x should first verify that a 1.x release is published and then target the newest one. If none exists, the upgrade stops without writing a pin. Two commands supply the answer, and the second is read through its `releases` keys:

```bash
pip index versions anthropic
curl -s https://pypi.org/pypi/anthropic/json
```